`advisor: {"type": "enabled", "model": ...}` gives a Claude Managed Agents (beta) agent on the `multiagent_20261001` type an advisor, a model it can consult mid-turn. The member is a sibling of `workflows` and `subagents` in the same `multiagent` block. On this type it is the only way to declare an advisor: a `{"type": "advisor"}` entry never goes in the roster list `subagents.predefined_agents`. Advisor models are not available on Amazon Bedrock.

```python
multiagent={"type": "multiagent_20261001",
            "workflows": {"type": "enabled"},
            "advisor": {"type": "enabled", "model": ...}}
```